**Postmortem: the proxy throttled on stale numbers**

*Summary.* Our internal proxy sits in front of the Claude API and paces outgoing traffic. Its thresholds lived in a configuration file that someone had copied from the Claude Console long ago. The file no longer matched our organization's configured limits, and it had no row for a model string that one team had started sending.

*Cause.* Hardcoded values drift when Anthropic adjusts limits. Nothing in the proxy ever checked them again.

*Fix.* The proxy now reads its limits from the Rate Limits API, part of the Admin API, once at startup and again on a schedule. It uses the Anthropic Python SDK with an Admin API key:

```python
import anthropic

client = anthropic.Anthropic()

def load_limits():
    table = {}
    # Iteration fetches more pages automatically.
    for entry in client.organization.rate_limits.list():
        if not entry.models:
            continue
        values = {limit.type: limit.value for limit in entry.limits}
        for model in entry.models:
            table[model] = values
    return table
```

*Why it is written this way.* Each entry describes one rate limit group, a set of limits that several model versions can share. When `entry.group.type` is `model_group`, `models` names every model ID and alias that counts against the group, so the table can resolve any model string that a caller sends. Other group types return `null` for `models`, and the `if not entry.models` check skips them. The `limits` list holds `{type, value}` pairs: `type` names the limiter, for example `requests_per_minute`, `input_tokens_per_minute` or `output_tokens_per_minute`, and `value` is the configured limit.

*Follow-up.* The models in one entry draw on a single set of limits, so the proxy's counters must be kept per group, not per model string.